`allowedHosts` in the Java and PHP SDKs, `AllowedHosts` in C# and Go, and `allowed_hosts` in Python are spellings of one field: the list of hosts that a Claude Managed Agents (beta) cloud sandbox can reach under `limited` networking. Every item is either a bare hostname or a wildcard pattern like `*.example.com`. A URL scheme, a port or a path does not belong in an item. In Python:

```python
environment = client.beta.environments.create(
    name="api-access",
    config={
        "type": "cloud",
        "networking": {
            "type": "limited",
            "allowed_hosts": ["api.example.com"],
        },
    },
)
```